**The cold-start interview and the practice profile**

The cold-start interview is the setup skill in each Claude for Legal plugin (`anthropics/claude-for-legal`), run as `/<plugin>:cold-start-interview`. It writes a practice profile, a plain-English file describing the team's playbook, escalation rules and house style, to this path:

```
~/.claude/plugins/config/claude-for-legal/<plugin>/CLAUDE.md
```

Every other skill in the plugin reads from that file. The repository's README tells users to run the interview first and calls skipping setup "the single most common reason a skill produces generic output."